**`UntitledSingleSelectEnumSchema`**

`UntitledSingleSelectEnumSchema` defines an enum from which one value is selected and whose values have no individual display titles. It comes from SEP-1330, a Model Context Protocol (MCP) proposal created on 2025-08-11. The type relies on the plain JSON Schema keyword `enum`, which makes it the simpler option when the values are human readable. In TypeScript:

```typescript
export type UntitledSingleSelectEnumSchema = {
  type: "string";
  title?: string;
  description?: string;
  enum: string[]; // Plain enum without titles
};
```

This is the design as accepted; authoritative requirements are in the current MCP specification.